Claude Fable 5 acting as an orchestrator, a model that delegates work to another, was paired with one Claude Sonnet 5 worker on 10 problems from the BrowseComp browsing benchmark that Fable 5 reliably solved alone. The pair averaged $6.45 USD per run against $11.99 USD for Fable 5 alone, about half. At the 90th percentile it cost $12 USD against $33 USD, about a third. Anthropic gives the delegated figures a measurement band of about 20%, and they come from the same runs that were used to select the problems.